**Q: I'm fairly new to DCF work. Where does the initiating-coverage skill get its unlevered free cash flow, and how is the figure built up?**

A: The valuation workflow of the initiating-coverage skill, in Anthropic's anthropics/financial-services repository, takes unlevered free cash flow (FCF) from the DCF Inputs tab of the financial model built in Task 2. For each year from 2025E to 2029E, EBIT is multiplied by one minus the tax rate to give NOPAT (net operating profit after tax). Depreciation and amortization (D&A) is added, and then capital expenditure (CapEx) and the change in net working capital (NWC) are subtracted:

```
EBIT
× (1 - Tax Rate)
= NOPAT
+ D&A
- CapEx
- Chg in NWC
= Unlevered FCF
```